**Is `created_at.gte` for the daily Security posture re-read always "now minus 15 days"? I'd like to hard-code it.**

That covers the normal case, but two situations need a different value. Both depend on the start times you record for daily re-reads that complete.

- **No start is recorded:** set `created_at.gte` as far back as you need. The Compliance API Activity Feed keeps activities for 6 years.
- **More than a day has passed since the latest recorded start:** set `created_at.gte` to 15 days before that start, rather than 15 days before now.

For example, if the last completed re-read began on November 10 and the next one runs on November 13, count back from November 10 and read from October 26.